Priyanka teaches an evening programming course at a community college and is choosing a Claude Code plugin to demonstrate to her students. She would rather show something that many developers have already picked up than something obscure, so she looks for a number indicating how widely it has been adopted.

The Claude marketplace page for the Superpowers plugin gives one. Among the details on the listing, next to a link for viewing the plugin's source, is an install count, which showed 1,009,371 installs. Superpowers is described there as a core skills library for Claude Code, covering test-driven development, debugging, collaboration patterns and proven techniques. In her course notes, Priyanka records 1,009,371 as the figure that the listing displayed when she read it.